MyChatBot is a product listed in the Claude marketplace that gives a business an AI sales agent. The agent talks with customers in four places: the business's own website, Telegram, WhatsApp and Instagram. According to MyChatBot's listing, the agent works around the clock, and in those conversations it answers questions, recommends products, captures leads and takes orders.